**Q: Beyond what the company says about itself, where does initiating-coverage look for the industry and competitor picture?**

Task 1 (Company Research) of the initiating-coverage skill, in the equity-research plugin of Anthropic's anthropics/financial-services repository, calls these its secondary sources, used for industry and competitive context. There are five kinds. The first is competitor websites and SEC filings. The second is industry research reports, with Gartner, Forrester and IDC named as examples in an open-ended list. News articles and trade publications come next, followed by market research reports. LinkedIn profiles for key executives complete the set. They complement the primary sources on the company, such as its own filings, website and investor materials.